**Who does what when Claude uses a shell**

Giving Claude shell access through the Claude API bash tool (`bash_20250124`) divides the work between two parties. Claude chooses commands. The developer's application executes them. This arrangement is what the term *client tool* means: Claude runs nothing itself, and it expresses each request as a `tool_use` block that names a command.

The exchange proceeds in round trips. Claude returns a `command`, the application runs it in a bash session that it owns, and the application sends the output back in a `tool_result` block, with stdout and stderr combined. Having read that output, Claude either asks for a further command in the same session or replies with text.

The session itself is invisible to the API, which is stateless. Nothing about the shell travels from one request to the next, so three decisions fall to the application: when the session begins, how long it stays alive, and when it is restarted.

The client-side design also appears in the tool's data retention terms. The bash tool is eligible for zero data retention (ZDR), with restrictions that apply to Covered Models, and it runs in the developer's own environment.

Four kinds of work fit this pattern:

- **Development workflows**, where Claude asks the application to run build commands, tests and development tools.
- **System automation**, which covers running scripts, managing files and automating tasks.
- **Data processing**, such as processing files, running analysis scripts and managing datasets.
- **Environment setup**, which means installing packages and configuring environments.

In all four, the commands act on the machine where the application keeps its bash session.